**Overriding your Claude Code settings files at launch**

JSON handed to Claude Code at startup outranks `~/.claude/settings.json`, `.claude/settings.json` and `.claude/settings.local.json`, yet an organization's managed settings still sit above it. You can write that JSON directly in the command or give the path of a file that contains it. Some keys are out of reach this way: those classed as `Managed` or `Global config`, plus certain user keys, `prependPlugins` among them. The flag that carries the JSON is `--settings`, and `/status` shows its values as `Command line arguments`.